The `solution/` app of Deal Desk, a Claude Managed Agents workshop project in Anthropic's anthropics/cwc-workshops repository, is the finished reference for the workshop. It is the same Next.js app as `starter/`, the version participants build on, with one difference: all the route handlers in `app/api/` are fully implemented, whereas `starter/` has them stubbed with TODOs.